**Q: Since Claude can't see my password with the 1Password integration, it's totally safe to point it at my most important accounts and just tap approve, yeah?**

That overstates the protection. 1Password for Claude reduces credential exposure, but letting an AI work in your browser still carries risk.

Read every approval prompt instead of confirming by reflex, so you know which credential Claude is asking for before it gets used. Before you work with sensitive accounts, review the Claude Help Center article "Use Claude in Chrome safely." 1Password for Claude is in beta for paid plans (Pro, Max, Ultra, Team, Enterprise) with Claude Desktop on macOS, and it relies on Claude in Chrome.